**I heard Balyasny's AI chief put the firm's 2026 progress down entirely to better models. Is that what he said?**

No, he credited more than the models. Charlie Flanagan, Chief AI Officer of Balyasny Asset Management, said in an interview Anthropic published on September 17, 2026: "2026 is the year we moved from AI systems that do search to AI systems that do work." He said the key change had been not just the models but the harnesses around them, and he named Claude Code as an example of such a harness. In his account, harnesses let the firm's AI solutions take on more complex and longer-running tasks. The firm can give an AI an outcome rather than a prompt and have it keep working until the job is complete.